# FAQ for web developers: Claude messages in TypeScript and PHP

These answers apply to `@anthropic-ai/sdk` v1 and to the Claude PHP SDK version that uses API version `2026-10-21`. Both now have a separate message type for each role: user, assistant and system.

**My PHP code writes messages as arrays. Can I drop `'role'` now that roles have classes?**
No. Arrays behave as before and still need `'role'`:

```php
['role' => 'user', 'content' => 'Hello, Claude']
```

**Which PHP namespace has the per-role classes?**
Look in `Anthropic\Messages`. The beta counterparts are in `Anthropic\Beta\Messages`.

**Why does TypeScript reject an interface that extends `Anthropic.MessageParam`?**
The name now refers to a union, which an interface can't extend and a class can't implement. Declare an alias:

```typescript
type StoredMessage = Anthropic.MessageParam & { id: string };
```

You can also name the type of a single role, for instance `UserMessageParam`.

**I ruled out strings with `typeof`. Why can't I map over beta content?**
A `BetaMessageParam` may have `undefined` content, since `content` is optional on a beta system message. Excluding strings leaves `undefined` possible, so test for an array:

```typescript
// Before
const types =
  typeof message.content === "string" ? [] : message.content.map((block) => block.type);

// After
const types = Array.isArray(message.content) ? message.content.map((block) => block.type) : [];
```

**How should I type a variable that holds beta user or assistant content?**
Declare it as `BetaMessageContentParam`. The indexed type `BetaMessageParam["content"]` includes `undefined` in v1.